A legal-research startup runs Claude on Amazon Bedrock and has just acquired a smaller company, along with its AWS account. The team wants requests from that account to identify which law firm they come from, so an engineer opens the Verification Portal to connect the account to the startup's Anthropic organization. The portal refuses it.

Identifying end customers this way relies on user profiles, whose IDs attribute requests to end customers. On Bedrock, each AWS account that sends those IDs is first linked to the organization that creates the profiles. One cause to check is an earlier link made by the acquired company: the Verification Portal refuses an AWS account, or a Google Cloud project for Claude Models on Google Cloud (Google managed), that is already linked to another organization. The startup can't unlink the account itself, so it contacts its Anthropic account team to move it.